**Q: As a partner supervising several engagements, I want to know what stops the ai-governance-legal matter-workspace skill from looking into another client's files or editing things silently.**

Two instructions in the skill address this. First, it tells Claude never to read across matters unless `Cross-matter context` is set to `on` in the practice-level CLAUDE.md, the plugin's practice profile file. Without that setting, each matter, meaning one client or engagement, is to be handled apart from the others. Second, it tells Claude to show the user what changed and to confirm before writing. That step follows the dispatch of the subcommands, which include creating, switching and closing a matter. The skill is part of the ai-governance-legal plugin in Anthropic's claude-for-legal GitHub repository.